A graduate student paying out of pocket wants to try a long literature-review agent but fears an open-ended bill. She would like the run to stop at about two dollars.

Claude Managed Agents supports an optional hard cap per session. She adds a `budget` to the body of the request that creates the session:

```json
"budget":{"type":"limit","max_list_cost":{"amount":"200","currency":"USD"}}
```

The `amount` is whole US cents written as a string, so `"200"` means $2.00. A budget can be added at creation time only, so she has to include it before the session exists. Spending is priced at public list rates. The total can also overshoot the cap by the request in flight when the limit is reached, so her final cost may land above $2.00.